An internal IT helpdesk bot on Claude Opus 5.6 occasionally fails mid-conversation with a "bound to a different conversation" 400 error. The developer is sure that nothing rewrites old messages. The history builder does skip blocks with no content to keep things tidy, though, and the ticketing MCP server recently gained a tool.

Either can be responsible. When a Messages API request returns a thinking block, the API confirms that the system prompt, tools, and messages ahead of it are unchanged, and Claude Opus 5.6 returns the error by default when that check fails. Leaving an empty thinking block out of the history can fail it. A change in an MCP server's tool list can as well.

The history builder should therefore keep empty thinking blocks. Planned changes to the system prompt or tools, including ones made to fix other migration problems, belong in new conversations so that earlier turns stay unedited.